The Claude Team and Enterprise plans have a set of features in common, according to Anthropic's Claude Code product page. Both include Code Review, Claude Code on web and mobile, Claude Cowork, and Claude Design, Slides, and Docs. Code Review is the feature that checks pull requests for bugs for Team and Enterprise plans using GitHub. Usage limits apply, and Anthropic can change plans at its discretion.